**Detecting dead runners versus stuck runners**

A Claude Code self-hosted runner (Team and Enterprise public beta) can fail by dying or by staying alive while no longer polling, and each case has its own signal. For the stuck case, set an alert on `last_poll_age_seconds`, a series exposed at `/metrics`. A health probe won't notice it, because once startup is over, a living process always gets a `200` response. That probe is suited to the dead case, and its target is `GET /healthz` on port 8080, or on the port you pass to `--health-port`.